# Design note: a member browser built on List Workspace Members

**Purpose.** An internal screen shows the members of one Workspace at a time, using the Claude API's List Workspace Members endpoint at `GET /v1/organizations/workspaces/{workspace_id}/members`.

**Input.** The screen needs one required value, the ID of the Workspace. It fills `workspace_id`, a string and the sole path parameter of the endpoint. Switching to another Workspace means building a new URL with that Workspace's ID.

**Headers.** The endpoint accepts `anthropic-version` as a string header and marks it optional. This design sends it on every call with the value `2026-10-21`, kept in one configuration setting so that all requests agree.

**Row model.** Each row comes from one entry of the response's `data` array. An example entry looks like this:

```json
{
  "type": "workspace_member",
  "user_id": "user_01WxYzAbCdEfGhJkMnPqRsTu",
  "workspace_id": "wrkspc_01AbCdEfGhJkLmNpQrStUvWx",
  "workspace_role": "workspace_admin"
}
```

The table displays `user_id` and `workspace_role` as columns. `workspace_id` appears once in the heading, and `type` is not shown. Since `workspace_admin` is one example of a role, the role column prints whatever value arrives and does not assume a fixed one.

**Paging state.** After each response the screen stores the page's two boundary IDs. `first_id`, the ID at the head of `data`, is saved for the "Back" control, which sends it as the `before_id` query parameter to load the previous page. `last_id` is saved for the "Forward" control. Either value may be null, and in that case the matching control is disabled.